**Refusal or exception at the end of a failing fallback list?**

The answer depends on the Claude SDK language. For non-streaming requests, Ruby returns the refusal once the final entry fails, and C# raises that final entry's error. Both try the following entry after an error instead of stopping. C# adds one token-free resend after a 400, limited to retries that had a credit token plus entry fields other than `model`. The beta client-side refusal fallback middleware responsible is `Anthropic::BetaRefusalFallbackMiddleware` in Ruby and `BetaRefusalFallbackHandler` in C#.